Someone who canceled Claude and later resubscribed to Max or Ultra keeps credit for all the time since their first paid bill, and the same holds after a pause or a plan change. Colleagues with premium seats in one Team or legacy seat-based Enterprise organization all get an identical count of Fable limit resets, because the organization's first paid bill is the starting point. This measurement, taken at the Claude Fable 5.2 launch on November 9, 2026, is the subscription length that sets how many resets of spent Fable usage are granted, from one to three.